**Q: Our agent on the Claude API sometimes adjusts its tool list between turns, and I suspect that lines up with our prompt cache misses. A teammate says cache diagnostics can show whether the tools were what changed. Is she right?**

She is. Cache diagnostics, which Anthropic announced in public beta on May 13, 2026, has the Claude API report a `cache_miss_reason` when a request misses the prompt cache. That value shows whether the model, system prompt, tools, or messages changed from the previous turn, so tools are one of the four things it covers. To get it, pass `diagnostics.previous_message_id` on the Messages request and send the `cache-diagnosis-2026-04-07` header, which the public beta requires.